The advisor tool, a beta feature of the Claude Messages API (beta header `advisor-tool-2026-03-01`), lets a faster executor model consult a higher-intelligence advisor model mid-generation. Its definition goes in the request's `tools` array and has three required parameters. `type` must be `"advisor_20260301"`, `name` must be `"advisor"`, and `model` holds the advisor's model ID.

```json
{"type": "advisor_20260301", "name": "advisor", "model": "claude-opus-5-6"}
```